**When Claude Code dictates in English but replies in another language**

A Claude Code user can end up with speech transcribed as English while Claude's written replies still follow the configured language. This happens when the `language` setting names a language missing from the supported dictation list, so dictation reverts to English and text responses are left unchanged. Notice of the mismatch comes at the moment dictation is turned on, as a warning from `/voice`.